So that the public can read the published results of NIH-funded research, scientists have to deposit their final peer-reviewed journal manuscripts in PubMed Central, a digital archive. The duty covers manuscripts arising from NIH funds and applies once they are accepted for publication. This requirement is the NIH Public Access Policy, summarized that way in the example text under 10.1.11 of `FDA-Clinical-Protocol-Template.md`, the template in the clinical-trial-protocol skill of Anthropic's anthropics/healthcare repository.